**Nothing opens, but the work shouldn't be killed**

Ravi, a machine learning engineer, has five Claude Code background sessions in progress. Each time he attaches to one, peeks at it, or runs `claude logs`, he's told that the background service did not respond. Rebooting would stop all five.

The supervisor, the process that runs the background sessions listed in agent view (research preview), has likely stalled. He can replace it and leave the sessions alive:

```bash
claude daemon stop --any --keep-workers
claude agents
```

The first command stops the supervisor, and `--keep-workers` keeps his background sessions running through the restart. The second starts a new supervisor. On macOS and Linux, he must run `claude agents` within about a minute of the old supervisor ending, or the sessions stop for lack of a supervisor.